Every check has passed for a developer of a plant-care reminder app: registering through the app's Claude connector worked, and so did signing back in. He is ready to close the browser tab, but the trial has left things behind in Claude and in his own user database.

The test procedure for sign-up from your connector, part of the Signing in with Claude beta, ends with a cleanup of three actions. He removes the connector from Claude, deletes the account that the test created in his product, and logs out. This also prepares him for another run. A new-user test needs a browser that isn't logged in to the product and no product account with the Claude account's email address, and deleting the account and logging out restore both conditions.